The guest lecture "Back to Individual Contributor (IC)", listed on claude.com with Grab's Ryan Law as speaker, is to cover what good engineering leadership looks like "when code is cheap". Its listing breaks the topic into three parts: what to measure, how to review, and how to influence without a team under you. The third part matches the position of an individual contributor (IC), an engineer who does not manage people. The lecture was scheduled for December 17, 2026.